**Someone mentioned the "would-be prefix" while estimating prompt-caching savings for Claude. What is that, and what rate do I apply?**

The would-be prefix is the input that is shared across your Claude API requests and byte-stable, meaning identical down to the byte each time. A system prompt or tool definitions that never vary are examples. Only that input enters the prompt-caching savings ceiling, the most that caching could save. To size the ceiling, take the spend on the prefix and reprice it at the cache-read rate of the model you use. Cache reads cost a fraction of the base input price, and the fraction differs by model, so no single figure works everywhere. Look up the rate for your specific model on the Pricing page.